**Two Executives on Anthropic's Reseller Program for the Claude Partner Network**

Anthropic's announcement of a reseller program for the Claude Partner Network carried comments from its executives for the two launch countries, Japan and Korea. Their remarks stress different parts of the company's case for letting partners sell Claude to their own customers.

Hidetoshi Tojo, Anthropic's Executive Officer and Head of Japan, began with relationships. Companies in Japan, he said, have long grown alongside local partners they trust. He continued: "With this reseller program, our partners can bring Claude to customers in their own language and currency, through the contracts they already have."

KiYoung Choi, Anthropic's Representative Director of Korea, began with pace, saying that Korean companies are moving quickly from testing AI to putting it to work across their businesses. Choi added: "Our reseller partners know their industries and customers well, and this program gives them the training and support to help more organizations in Korea adopt Claude with confidence."

Both comments match the rationale that Anthropic gave for the program as a whole. Businesses moving AI into production, the company said, need partners who bring deep technical expertise with strong support behind them. It said the program would help businesses work in their local languages and currencies and through existing contracts with authorized partners they already use.

The invoicing terms put the currency point into practice. A partner sells Claude directly to its customer through one contract and one invoice, in local currency.